A string like `req_018EeWyXxfu5pfWkrYcMdjWG` is a Claude API request ID, and it arrives in the `request-id` header of the HTTP response. Developers using the Anthropic Python SDK need not dig through headers for it, because the SDK places the value on each response object it returns. The attribute to read is `_request_id`, which is public even though it carries an underscore prefix.

```python
import anthropic

client = anthropic.Anthropic()
reply = client.messages.create(
    model="claude-opus-5-6",
    max_tokens=1024,
    messages=[{"role": "user", "content": "Explain recursion briefly."}],
)
request_id = reply._request_id
```